**Q: Can I turn off the progress summaries for subagents in Claude Code? I don't read them, and I don't want requests spent on them.**

Set `CLAUDE_CODE_DISABLE_AGENT_PROGRESS_SUMMARIES` to `1`:

```bash
CLAUDE_CODE_DISABLE_AGENT_PROGRESS_SUMMARIES=1 claude
```

This turns off subagent progress summaries, the updates written about a subagent's work, and it also turns off the requests that write them. The summaries are not merely hidden, so it addresses both of your concerns. The variable was listed in the release notes for Claude Code 2.1.323 (November 12, 2026), but those notes said that it had been available since 2.1.318. You don't need 2.1.323 itself, because 2.1.318 or any later version supports it.